**Q: I exported my Claude API key yesterday and everything worked. New terminal today, and it's gone. Why?**

The export applies only to the shell session in which you ran it. To use the key in the new terminal, set it again:

```bash
export ANTHROPIC_API_KEY="sk-ant-..."
```

The Claude SDK and Anthropic's `ant` CLI both read `ANTHROPIC_API_KEY` automatically. In Python, for instance, `client = Anthropic()` needs no key argument before you call the Claude Managed Agents beta.

Creating an API key and exporting it is the alternative to signing in through the browser with `ant auth login`, which is the recommended method for local development. If you do both, the CLI sign-in is not used automatically while `ANTHROPIC_API_KEY` is set.